The model's context window is the ceiling for an extended thinking budget on the Claude API when the interleaved thinking beta (`interleaved-thinking-2025-05-14`) is in use. A budget equal to the window size is within that limit, while anything bigger needs to be reduced. Going over returns status 400, type `invalid_request_error`, with a message pointing at `budget_tokens`:

```text
`thinking.budget_tokens` should not exceed maximum possible tokens in the context window.
```